**Incident review (illustrative): a 400 error after the first compaction**

*Symptom.* A support agent built on the Claude API with `claude-opus-5-6` runs well for dozens of turns, then fails with "The block is bound to a different conversation." The error comes from the prefix check in preserved thinking, which rejects a thinking block when the content before it differs from what was there when Claude produced it. This message can go on to name the change, but here it names none.

*First move.* An error with no named change leaves the comparison to the developer, so the on-call engineer pulls the logged request bodies and diffs them.

*A false lead.* The error points at a message index that holds a user turn in the team's array. The history contains `role: "system"` messages, and the error counts each of those as part of the preceding message, so its position can run low. The engineer resends with the beta header `thinking-binding-controls-2026-08-01`, thinking type `"adaptive"`, and `thinking.block_binding.prefix_mismatch_behavior` set to `"drop_block"`. The response then reports dropped blocks in `input_transformations`, where each `path` is the block's location exactly as sent.

*Narrowing it down.* For a `prefix_binding_mismatch` entry, the region to inspect is `system`, `tools`, and `messages` up to the first entry's `path`, measured against the conversation at the moment that block was produced. Had every thinking block been listed, `system` and `tools` would have been the first suspects.

*Cause.* The code sent a compaction block while leaving in the messages it summarizes, a known cause of this error when no change is named.

*Follow-up.* The affected conversation keeps `"drop_block"` on every later request, because the API doesn't store the setting and the saved history still holds the change.